**I cloned a project, and now Claude Code tells me it "ignored CLAUDE_CODE_ENABLE_CFC in this project's settings". Do I have to fix something?**

Nothing is required, and you can keep working as you are. The warning means the project tried to turn on Claude in Chrome, Claude Code's browser integration, from its `.claude/settings.json` or `.claude/settings.local.json`, and Claude Code didn't allow it. If you want a change, pick by goal:

* **Browser tools right now**: exit and start again with `claude --chrome` in your shell.
* **Browser tools in later sessions**: run `/chrome` at the Claude Code prompt and turn Chrome on by default. This increases context usage, since the browser tools and their instructions stay loaded.
* **No warning and no browser tools**: delete the `CLAUDE_CODE_ENABLE_CFC` line from the project's settings file.